Box-office staff at a regional theater want to analyze seat sales inside their spreadsheets instead of waiting for a script. The developer who wrote the script, which calls the Messages API at `/v1/messages`, considers handing them Claude for Excel and assumes that prompts would be treated just as they are today.

That assumption is wrong. The theater's organization has zero data retention (ZDR), under which prompts and responses are not stored at rest after the API response is returned, except where needed to comply with law or combat misuse. The Messages API is ZDR-eligible. Claude for Excel is not currently ZDR-eligible, so it does not support zero data retention. The developer can describe the trade plainly: analysis that stays in the Messages API script remains within ZDR, while work moved into Claude for Excel does not get that treatment.